For people doing financial or business analysis who want the views of industry experts included in their work, the Claude marketplace on claude.com lists a plugin for that purpose. It supplies expert context and insights as part of the analysis, and it is presented under the short tagline "Expert-led enhanced insights". That plugin is Third Bridge.